A karaoke app asked Claude in bulk for a trivia line about each song in its library. The loader assumes that every item contains a reply, which holds for only one of the four outcomes in the Message Batches API.

Each result states its outcome in `result.result.type`. A `"succeeded"` result has the reply in `result.result.message`, whose `content` blocks of type `"text"` hold the words. An `"errored"` result carries an error, `"canceled"` marks a canceled request, and `"expired"` calls for resubmitting. In TypeScript, with `messageBatch` returned by `create`:

```typescript
for await (const result of await client.messages.batches.results(messageBatch.id)) {
  switch (result.result.type) {
    case "succeeded":
      for (const block of result.result.message.content) {
        if (block.type === "text") console.log(block.text);
      }
      break;
    case "errored":
      console.log(result.custom_id, result.result.error.error.type);
      break;
    case "canceled":
      console.log(`${result.custom_id} was canceled`);
      break;
    case "expired":
      console.log(`${result.custom_id} needs resubmitting`);
      break;
  }
}
```

The expired songs go into the next batch.